A student building a tutoring app in Flutter wants learners to tap a button and land in a live video room, but she is unsure what has to happen in what order. The Zoom plugin for Claude, kept under `partner-built/zoom-plugin` in the GitHub repository `anthropics/knowledge-work-plugins`, includes a Video SDK Flutter example called "Session Join Pattern" that lays out four steps:

1. The backend signs the Video SDK session token.
2. The app creates a `JoinSessionConfig`, the object that holds the join settings.
3. The app calls `joinSession`.
4. The UI reacts to session and user event callbacks.

Each step supplies what the next one needs. The signed token goes into the config, and the config is the argument to `joinSession`. Her screens then update in response to the callbacks about the session and its users.